**I'm new to this and keep seeing "semantic" and "lexical" search mentioned together. What does each one actually do in a hybrid setup?**

They split the work by the kind of match they look for. In the hybrid RAG design taught in the Claude Academy course "Building with the Claude API", the semantic side uses embeddings and a vector database to surface content that is conceptually related to the question. The lexical side is classic text search, and its job is finding passages with the exact terms. Take the question "What happened with INC-2023-Q4-011?": the semantic search looks for content related in meaning, while the lexical search looks for passages containing that ID. The pipeline then merges the two result sets.